Coordination philosophy is the core distinction among multi-agent patterns in Anthropic's guide "Building Effective AI Agents". The guide puts the contrast as "centralized control versus distributed autonomy versus structured orchestration", which corresponds to hierarchical systems led by a supervisor, collaborative systems of peer agents, and agentic workflows. It adds that organizations frequently combine these patterns to create solutions matching their specific business requirements.